**Optional items when adding Claude Science app work**

The move from the Claude Science app to Claude offers several optional items besides projects: memories about you, Specialists, custom skills and, on Pro, Max and Ultra, websites you allowed. Each Specialist becomes its own plugin that can be turned on or off. Custom skills include drafts, uploads and GitHub imports. Published skills are already in Claude, and featured connectors are included in Claude Science. On Team and Enterprise, Specialists and custom skills stay behind when the admin blocks custom skills. With HIPAA compliance enabled, skills, Specialists and memories don't come over.